Anyone checking whether their Claude subscription allows discounted prepayment for extra usage should look at the plan name. Pro qualifies, as do Max, Ultra, and Team. On those four plans, usage credits (which pay for use beyond the plan's included limits) can be pre-purchased at up to 30% below standard rates. The feature that provides this discount is called usage bundles.